**Q: `ant apply` printed `refusing to apply` on my Slack × Claude Managed Agents project. A teammate was in the Console earlier, so I'm guessing that's related?**

That guess fits what the message means. According to the quickstart's CLAUDE.md, when `ant apply` prints `refusing to apply`, a resource was changed or archived in the Console. A `--force` flag exists, but the CLAUDE.md tells Claude not to start there: it should show the user the reason before reaching for `--force`. If Claude is driving the setup for you, that instruction means the reason for the refusal should be in front of you before the apply is forced.